A tabletop-game map generator produces printable dungeon PDFs, sometimes as an array of bytes and sometimes as an open stream. Its C# developer wrote separate wrappers for each before sending them to Claude.

The wrappers are unnecessary with the Claude Files API. `FileUploadParams.File` takes a `BinaryContent`, which implicit-converts from both `Stream` and `byte[]`, so either can be assigned directly:

```csharp
FileMetadata meta = await client.Files.Upload(new FileUploadParams { File = mapBytes });
```

To set the file name and content type, the developer builds the object by hand:

```csharp
File = new BinaryContent
{
    Stream = File.OpenRead("doc.pdf"),
    FileName = "doc.pdf",
    ContentType = new("application/pdf"),
},
```

Here `Stream` supplies the content, `FileName` names it, and `ContentType` marks it as a PDF. Both forms go through `client.Files.Upload`, which needs Anthropic C# SDK 12.41.0 or later and no beta header.